Order matters when a Rust program runs tools or extends a conversation after the Claude API's server-side refusal fallback (a beta feature) has fired. First, strip from `message.content` any thinking and tool calls that the refusing model produced. Only then call `tool_uses()` to read tool calls or `add_message()` to append the reply. The `anthropic` crate, the beta Rust SDK, exposes the cut-off point as a content block that must be kept in place: everything to strip sits before the block for which `block.kind() == "fallback"` is true.